A user who wants to size the total addressable market (TAM) for mid-market fintech in North America can state that go-to-market outcome and leave the choice of skill and tools to Claude. The same approach covers listing VPs of Engineering at NYC Series B startups with 50-200 employees, or finding companies like Snowflake and ranking the accounts that fit best. All three requests appear as sample prompts in the listing for the ZoomInfo plugin.